**`"haiku"` in the Agent SDK workshop's sub-agent configs**

`"haiku"` is the model value used by all of the starter sub-agent configs in Anthropic's Agent SDK workshop. A sub-agent is a worker that the main agent spins up on demand. The Claude Agent SDK for Python lets sub-agents run on a different model than the main agent, so these starter sub-agents use `"haiku"` while the workshop's default `MODEL` in `config.py` is `claude-sonnet-4-6`.